**A 400 error when continuing a paused turn**

A 400 error on the request that continues a `pause_turn` response can come from a missing resumption token. The standard Claude Messages API approach to a paused server-tool turn resends the assistant content with the same tools and involves no token. One beta feature works differently: its paused responses are continued with their resumption token, and a tokenless continuation with the feature turned on can be rejected. That feature is Resumable Messages, which lets a single turn extend over multiple requests.